**The Slack page's enable switch and shared Grid channels**

The enable switch at the top of the **General** tab under **Claude's access > Channels > Slack** stops new Claude Tag conversations in channels shared across Enterprise Grid workspaces when it is turned off. A new mention from any workspace goes unanswered, even where a workspace's or channel's own switch is on. Routines and threads Claude already joined can keep running. Turning it off also stops Claude in your other channels, apart from workspaces and channels whose own switch is on.